**Q: I'm nervous about rolling back our uploaded Claude plugin. Won't I lose the newer versions for good?**

You won't lose any of them. In a Claude Team or Enterprise organization, **Revert to this version** deletes nothing, so every version of an uploaded plugin or skill stays in its **Version history** list in **Organization settings**. Reverting changes which version is marked **Current**, the one members get.

When you want to go forward again, open the menu of a newer version in that list and select **Make this the current version**. Because all versions are kept, reverting also isn't a way to remove a file from the plugin. That requires deleting the plugin and adding it again.